# Troubleshooting wrappers and hooks on a Claude Code self-hosted runner

These entries cover Claude Code self-hosted environments, in public beta on Team and Enterprise plans, where a runner that you deploy executes cloud sessions.

**Attachments stop downloading, with no error.** Check whether your wrapper script builds a new environment for the child. `CLAUDE_SESSION_INGRESS_TOKEN_FILE` is the absolute path to a per-session file containing the current session JWT, kept fresh across token refreshes. Shell subprocesses read it to fill the `Authorization` header when they fetch user-added attachments. `exec` preserves the variable automatically; a rebuilt environment has to carry it over.

**Directories remain after sessions end.** The per-session Claude config directory, `CLAUDE_CONFIG_DIR`, stays under `<base-dir>/_sessions/` unless the runner was started with `--remove-session-state`.

**A host config edit doesn't show up in a new session.** `CLAUDE_CONFIG_DIR` is written at session start from a snapshot of the host's config that the runner captured at its own startup. Writes inside the directory are isolated to that one session.

**Wrapper logs and hook logs show different IDs for one session.** The wrapper gets `CLAUDE_CODE_REMOTE_SESSION_ID` in `cse_...` form, while lifecycle hooks get `CLAUDE_RUNNER_SESSION_ID` in `session_...` form. The UUID variables match on both sides; in the wrapper the UUID is `CLAUDE_CODE_REMOTE_SESSION_UUID`. Swapping the `cse_` prefix for `session_` gives the ID in the session URL.

**A hook variable says `pool` where you expected `environment`.** A few hook environment variables, such as `CLAUDE_RUNNER_POOL_ID`, keep the word `pool`. The CLI flag and env var names use `environment`, as `--environment-secret-file` does.